**Is a try/catch around my API calls enough to catch async tools failures?**

*I'm designing error handling for a Claude Managed Agents session with async tools. My plan is to wrap every request and call it done. Am I missing anything?*

You'd miss one of three stages. In Claude Managed Agents (beta, header `managed-agents-2026-04-01`), a session with async tools can produce errors when you create the session, when the API rejects a `user.message` event that you send, and while the session runs. The first two come back with an HTTP status, such as 400, so your wrapper sees them. Errors from the third stage appear as events on the session's stream, so you also need code that reads the stream and reacts to events such as `session.error`.